**True or false: five claims about Claude API errors and limits**

**1. A 200 status always means a request finished within the server's time limit.**
False. With Resumable Messages, a beta feature that must be enabled, a request that reaches the limit ends in a 200 response with `stop_reason: "server_timeout"` in place of a `timeout_error`. Some exceptions apply.

**2. The Anthropic SDK checks the expected duration of non-streaming calls.**
True. It validates that a non-streaming Messages API request is not expected to go past a 10-minute timeout.

**3. On Claude Platform on AWS, the `request-id` header is the one to look up in CloudTrail.**
False. CloudTrail indexes the primary AWS request ID, `x-amzn-requestid`, which is read through the SDK's raw-response accessor. The secondary `request-id` value is Anthropic's and belongs in Anthropic support tickets.

**4. Claude Mythos Preview continues a prefilled last assistant message.**
False. Claude Mythos Preview and Claude 4.6 and later models answer with a 400 `invalid_request_error`: "This model does not support assistant message prefill. The conversation must end with a user message." Shape the output with structured outputs where the model supports them, with `output_config.format`, or with instructions in the system prompt.

**5. Setting `prefix_mismatch_behavior` is the cure for the 400 that says thinking blocks "cannot be modified."**
False. That error and the prefix check are different failures, and the setting might not clear it. A prefix check error is recognizable because it says a block is bound to a different conversation.